**New fields and methods on beta user profiles (Java SDK 3.18.0)**

Beta user profiles in the Anthropic Java SDK grew in version 3.18.0, dated 2026-12-07. Four fields were added: `policy_attestations`, `programs`, `enforcement_status` and `enforcement_actions`. The release also added eligibility list methods, namely list, retrieve and download, and gave those methods typed errors. Listing user profiles gained a filter on enforcement status.